**Denying a connector in cloud and self-hosted runner sessions**

To deny a claude.ai connector in Claude Code cloud sessions and self-hosted runner sessions, list it by name after the prefix `claude.ai`, in this form:

```
claude.ai <name>
```

The entry belongs in `deniedMcpServers`. On November 19, 2026, version 2.1.328 changed entries of this form so that they took effect in those two kinds of session as well.